An app built on claude-haiku-5-5, claude-sonnet-4-6, claude-sonnet-5, claude-sonnet-5-5 or claude-sonnet-5-6 can measure tokens and time level by level. So can one built on claude-opus-4-5-20251101, claude-opus-4-6, claude-opus-4-7, claude-opus-4-8, claude-opus-5, claude-opus-5-5 or claude-opus-5-6. The same holds for claude-mythos-preview, claude-mythos-5, claude-mythos-5-1, claude-mythos-5-2, claude-fable-5, claude-fable-5-1 and claude-fable-5-2. All of these support the Claude API's effort-level comparison, where effort controls token spend per response. Being on the list does not mean that a model offers all five levels, since `xhigh` and `max` support varies.